`text_block` is the variable in which Anthropic's Python content moderation examples store the first block of `response.content` whose `type` equals `"text"`. The `response` object is the result of `client.messages.create` in the Claude Python SDK, called with a prompt that asks for only a JSON object. The block's `text` attribute holds that JSON verdict, which the second line loads:

```python
text_block = next(block for block in response.content if block.type == "text")
assessment = json.loads(text_block.text)
```

Fields such as `"violation"` or `"risk_level"` are then read from `assessment`.